Models that allow larger skills handle the big jobs in skill scanning, the check for malicious skills and plugins in Claude Desktop on third-party (3P). One of them scans a skill that has a text file over 100 KB, or a skill or plugin that has over 400 KB of text in total. In Claude Desktop 20.12914.0 or later, when the organization's model list has no such model, the usual scanning model scans the plugin in parts.